A ski resort's platform team lets an automated tool sync credentials into Kubernetes. The tool has delivered the replacement value for the lift-status assistant's connection, but the pods have been running since last month.

The tunnel client in a Claude Enterprise MCP tunnel reads its connect token at startup, so the pods need a restart. When a secrets tool writes the token on a Helm install, the existing Secret stays in place and no new one is created. The team does the following:

1. Has the tool write the new token, and confirms that the Secret holds it.
2. Changes `tunnel.tokenVersion` in `values.yaml` to any new value and applies the change, which restarts the pods.
3. Waits until no old pod is left and each new pod is Ready.

The old token remains active throughout. An Owner revokes it only after no install uses it.